`UpdateWorkspace` is the `aws-external-anthropic` IAM action for `POST /v1/organizations/workspaces/{id}` on Claude Platform on AWS. It does not extend to `POST /v1/organizations/workspaces/{id}/archive`, which requires `ArchiveWorkspace`. On the collection path `/v1/organizations/workspaces`, `POST` requires `CreateWorkspace` and `GET` requires `ListWorkspaces`, and `GET /v1/organizations/workspaces/{id}` requires `GetWorkspace`. CloudTrail classifies all five as Management events, its type for control-plane operations.